**Q: I assumed integers needed their own schema in MCP elicitation and couldn't have a starting value. Wrong?**

Wrong on both counts, going by SEP-1034 (2025-07-22). Model Context Protocol elicitation, where a tool requests information on demand, uses a single `NumberSchema` whose `type` is either "number" or "integer". In TypeScript:

```typescript
export interface NumberSchema {
  type: "number" | "integer";
  title?: string;
  description?: string;
  minimum?: number;
  maximum?: number;
  default?: number; // NEW
}
```

You can optionally label the field with `title` and `description` and bound it with `minimum` and `maximum`. SEP-1034 added the optional `default`, which is a number, so both numeric types can carry a starting value. Later protocol changes are not reflected in that SEP, and the current MCP specification is authoritative.